The simplest possible Claude Code plugin, as plugin-dev's plugin-structure skill demonstrates it, has just one command and a minimal manifest. That demonstration, along with an explanation of when to choose such a pattern, is found in minimal-plugin.md. It belongs to a set of three complete examples in the skill, alongside standard-plugin.md and advanced-plugin.md.